For an e-learning platform, Claude can request captions for a lecture recording. The handler replies at once with the sentence "Captioning has begun," and nothing else marks the job as unfinished. Later it sends the captions against the same call, and the request is rejected.

Wording in `content` doesn't keep a call open. In the Claude Messages API, a `tool_result` with no `status` is final, so this call was never async, and the captions count as a second result. The 400 error is ``unexpected `tool_use_id` found in `tool_result` blocks``. That late result must be dropped; Claude can get the captions from a later tool call.

To send more than one result for a custom tool's call, use async tools: include the wait tool in `tools` and answer first with a running result.

```json
{
  "type": "tool_result",
  "tool_use_id": "toolu_caption_1",
  "status": "running",
  "content": [{"type": "text", "text": "Captioning has begun."}]
}
```